BillingMart's MCP server lists a group of tools whose names refer to clients, vendors and bills. On the BillingMart page of the Claude marketplace they include:

```
create_client
add_client_contact
archive_client
client_statement
archive_vendor
create_bill
attach_bill_document
```

Like every tool on the server, each one operates within the connected user's existing access rights.